Priya's team runs Claude Code through Amazon Bedrock, and she also keeps an Anthropic Console API key for side experiments. She installs the Claude app on her phone hoping to follow her coding sessions, then wonders which of those credentials will get her in.

Neither will. Cloud sessions (Claude Code sessions on cloud infrastructure) and Remote Control (driving a session on her own computer from the app) both require a claude.ai account. They aren't reachable with an Anthropic Console API key or from a third-party provider such as Amazon Bedrock.

To work with Claude Code from the Claude app for iOS or Android, Priya signs in with the same claude.ai account she uses for Claude Code. If she belongs to an organization, she signs in to that same organization in the app.